**`failed` result as a way to retire a tool (async tools, Claude Messages API)**

A `failed` result is a `tool_result` block with `status: "failed"` and non-empty text in `content`. It serves to retire a custom tool that was used for async calls when the model lacks mid-conversation tool changes, the beta feature that provides `tool_removal`. The tool's definition stays in `tools`, because omitting it causes a 400 error. Each further call to the tool gets an answer saying that the tool is no longer available:

```json
{
  "type": "tool_result",
  "tool_use_id": "toolu_09",
  "content": "The run_tests tool is no longer available.",
  "status": "failed"
}
```